Marisol keeps the books for a small architecture firm on a Team plan. Every month she asks Claude to collect invoices from supplier portals, and every month the task stalls at a sign-in screen until she types the password herself.

1Password for Claude fits this job. It works with Claude in Chrome, the browser extension that lets Claude read, click, and navigate websites. On macOS, it lets users complete tasks that require signing in: 1Password fills the credential directly on the page, so Claude never sees the password or the one-time code.

The integration is off by default for Team and Enterprise organizations, so Marisol can't use it until it has been enabled for her firm. It is for macOS users. The Help Center article "Get started with 1Password for Claude" gives the setup details and requirements.